Someone on a bike-share team renames `unlock_bike` to `release_bike` in the tool list, while the app's home-made lookup index still returns the old name. The next time a rider asks for help at a dock, the request fails.

The cause is a `tool_reference`, the pointer that tool search uses to name a discovered tool, aimed at a tool missing from the request's `tools` array. The Claude API returns a 400 `invalid_request_error` with a message of the form "Tool reference 'unknown_tool' not found in available tools", and doesn't process the request.

Every tool that could be discovered needs a complete definition in `tools`, under the name that references use:

```json
{
  "name": "release_bike",
  "description": "Release a bike from its dock for a rider",
  "input_schema": { "type": "object" },
  "defer_loading": true
}
```

After the rename, the index must return `release_bike` so that its references match this definition.